**Where a Skill's readable label comes from**

Every Skill in the Claude API has a label meant for people to read: one line of text, 255 characters at most, with no uniqueness guarantee. The caller can choose it when creating the Skill with `POST /v1/skills`. Without a supplied value, it is taken from the `name` in the frontmatter of the uploaded SKILL.md file, which is why it is never missing from a Skill object. The request parameter (optional, string or null) and the response field are both called `display_name`.